**Where the job's OIDC token comes from when Claude Code runs on Agent Platform in GitLab**

To authenticate through Workload Identity Federation, a GitLab job running Claude Code on Google Cloud's Agent Platform needs an OpenID Connect token whose audience matches the one configured on the Workload Identity Pool provider, for example the URL of your GitLab instance. You put that audience in `aud`, and GitLab mints the token and hands it to the job under the name `GITLAB_OIDC_TOKEN`. Both are declared in the job's `id_tokens:` block of this beta integration:

```yaml
id_tokens:
  GITLAB_OIDC_TOKEN:
    aud: https://gitlab.example.com
```